**Session limit and weekly limits on paid Claude plans**

The session limit and the weekly limits are the two types of usage limits that paid Claude plans have. The session limit resets every five hours. Weekly limits reset once every week. Both are usage limits, so they govern how much you can interact with Claude over time rather than how much fits in one chat. One exception applies: verified Ultra accounts have no five-hour limit.